Before a company reports next week, a sell-side associate needs to know what Wall Street expects and whether those expectations have been drifting up or down.

The `earnings-preview-single` skill, from the S&P Global plugin in Anthropic's anthropics/financial-services repository, covers this with the first of its Phase 4 searches. Claude runs this query through the Kensho Grounding `search` tool, with the company's ticker filled in:

```
[TICKER] earnings estimates consensus EPS revenue upcoming quarter
```

From the results, Claude is told to record three things: consensus EPS (earnings per share), consensus revenue, and the direction of estimate revisions over the last 90 days. The last item answers the associate's question about drift. Claude appends the findings, each with its source URL, to `/tmp/earnings-preview/kensho-findings.txt` immediately, before moving on to the next search.